**Q: My understanding is that a claude-for-legal DPA review ends with options for the lawyer, not a decision made for them. Correct?**

Correct. The `dpa-review` skill in the privacy-legal plugin of Anthropic's claude-for-legal repository closes its review of a Data Processing Agreement (DPA) with a next-steps decision tree, following the `## Outputs` section of CLAUDE.md. In the skill's words, "The tree is the output; the lawyer picks."

There are five default branches: draft the X, escalate, get more facts, watch and wait, and something else. The skill tells Claude to customize the options to what the review just produced, and it describes those five as "a starting point, not a lock-in."